# Onboarding Brief: What C# Developers Can Build On, and What Is Beta

New team members working with Claude from C# use Anthropic's official SDK for the language. Four capabilities come up in planning, and two of them carry a beta label.

| Capability | What the Anthropic C# SDK offers | Labeled beta |
|---|---|---|
| Tool use | Support through the Messages API | No |
| Automatic tool loops | `BetaToolRunner` | Yes |
| Microsoft.Extensions.AI | `IChatClient` integration with function invocation | No |
| Managed Agents | Supported | Yes |

**Tool use.** An application defines tools for Claude, and the C# SDK handles this through the Messages API. A tool execution loop is the repeated cycle of running the tools that Claude asks for and sending back their results. `BetaToolRunner` performs that cycle automatically, so a team that accepts a beta helper does not have to write the loop.

**Importing the runner.** The class is in `Anthropic.Helpers.Beta`, the namespace that holds the SDK's beta helper utilities:

```csharp
using Anthropic.Helpers.Beta;
```

**Microsoft.Extensions.AI.** Code written against the `IChatClient` interface from Microsoft.Extensions.AI can integrate with the Anthropic C# SDK. Function invocation is included in that integration, which matters to applications that already expose functions through this interface.

**Managed Agents.** The C# SDK supports Managed Agents as well. That support is in beta, and project plans that depend on it should record the status, just as they should for `BetaToolRunner`.